`!effort` is used with Claude Tag in Slack to set how hard Claude works in a thread. A user mentions Claude and includes `!effort` followed by a level, and the setting applies to that thread. Anthropic shipped it the week of December 14–18, 2026, and gave `xhigh` as an example level:

```
!effort xhigh
```